`raw_max_tokens` is a number on `SDKContextUsage`, the TypeScript Agent SDK's structured `/context` report (exported since v0.3.232). It is the window that Claude Code measures `total_tokens` against. That window is the model's context window, unless a lower auto-compact window applies, in which case the field holds the lower value. Examples are an auto-compact window you set yourself and the 200K boundary that Claude Code applies to some models with a 1M-token window.

```typescript
// usage is an SDKContextUsage
console.log(`${usage.total_tokens} of ${usage.raw_max_tokens} tokens`);
```